**One `BetaFallbackState` per user, per conversation, or one for the whole app?**

The usual scope is one per conversation. In the client-side fallback middleware (beta) for the Claude SDKs, the state holds the position of the fallback entry that took over after a refusal. Every request that shares the state starts at that entry and not at the model you requested.

A wider scope is fine when everything in it should move together. An app-wide state means that one refusal moves all the requests sharing it to the fallback entry.

```python
state = BetaFallbackState()  # one for each conversation

with state:
    ...  # Create a Message calls through the beta namespace
```

Python passes the state with `with state:`. TypeScript uses the `fallbackState` request option, and Go uses `betafallback.WithBetaFallbackState(state)`.